A paralegal named Dev is reading the privacy terms for an Anthropic research interview he plans to join. He notices capitalized words such as "Services" and wonders whether this short document replaces the longer one he already knows.

It does not. The Supplemental Anthropic Interviewer Privacy Policy, which covers participation in Anthropic research studies, surveys, or interviews, supplements the Anthropic Privacy Policy, and the two should be read together. Where the supplement addresses a matter, it applies in addition to the Privacy Policy for that matter. When Dev meets a capitalized term that the supplement uses but does not define, he looks it up in the Anthropic Privacy Policy, because that is where the term gets its meaning.